# Troubleshooting: my MCP issue, comment or pull request was acted on

This entry covers actions taken under the AI Contribution Policy of the Model Context Protocol (MCP) project.

## My issue was treated as spam

**Likely cause:** The issue was AI-generated, overly verbose and not edited by a human. The project treats such issues as spam.

**"But I disclosed it."** Disclosure is no defense here, because opening this kind of issue is prohibited either way.

## My comment disappeared

**Likely cause:** It was a drive-by AI-generated comment. These are deleted, and the people who post them are banned. The prohibition covers comments and replies in public issues, pull requests and discussions, with or without disclosure. The project is after high-signal feedback, and a response produced by aiming an agent at a pull request is not what it wants.

## My pull request was closed

**Possible causes:** The project reserves the right to close submissions that appear not to follow the AI disclosure policy. It may also close one whose author does not clearly understand the proposed changes.

**Prevention:** Disclose AI assistance and be sure you understand what you submit.

## I was banned

**Possible causes:** Four uses of AI can lead to a ban regardless of disclosure:

1. Opening overly verbose AI-generated issues that lack human editing
2. Posting AI-generated messages in the contributor Discord server
3. Posting AI-generated comments or replies in public issues, pull requests or discussions
4. Posting AI-generated multimedia

A ban can cover the `modelcontextprotocol` organization and its community spaces, and it can go as far as being permanent.